Claude Opus 4 changed what Mutiny, a startup that generates branded sales assets, decided to build. After the model arrived, the company re-architected its entire creation experience, moving from constrained, task-specific AI to an agent-first platform. Co-founder and CTO Nikhil Mathew described the result: "The agent is now multimodal and has tool-based access to do research, build the brand, and design the entire experience."